Reminder texts for a veterinary clinic are drafted by a PHP job that calls the Claude API. When a call fails, the job catches a bare `\Exception` and emails the same alert to the on-call developer, who then has to work out whether the app hit a rate limit or the service was overloaded.

The Anthropic PHP SDK has a more specific class to catch, `\Anthropic\Core\Exceptions\APIStatusException`. Its `->type` property exists for programmatic error classification, so the job can tell failures apart in code:

```php
try {
    $client->messages->create(
        model: 'claude-opus-5-6',
        maxTokens: 16000,
        messages: [['role' => 'user', 'content' => 'Draft a vaccination reminder']],
    );
} catch (\Anthropic\Core\Exceptions\APIStatusException $e) {
    echo $e->type?->value;
}
```

The printed value is a string such as `"rate_limit_error"` or `"overloaded_error"`. The job can put it in the alert's subject line or branch on it before deciding to send an email.